**Adapting an agent's rules to a domain**

Domain-specific limits are added differently for each role under `/scaffold-commerce-agent`, from the commerce-builder plugin in anthropics/commerce-agents. On a merchant agent the guardrail tuples are extended, with the caution that a tuple, once assigned, takes the place of the defaults. The tuples in question are `protected_fields`, `price_bearing_fields`, and `listing_update_blocked_fields`. On a shopping agent, each conduct rule that the domain imposes becomes a single prompt bullet, as the repository's travel, telecom, and entertainment examples show. The setting that carries those bullets is `domain_rules`.